Before each quarterly review, an engineering manager runs three separate checks on a directory and merges the results by hand. He would rather type one thing and get one report.

A single Claude Code plugin command can run several plugin scripts. The "Script-Based Analysis" example in the plugin-dev plugin's command-development skill, `commands/full-audit.md`, gives each script its own labelled section and passes the directory as `$1`. Its frontmatter sets `allowed-tools: Bash(*)` and `model: sonnet`.

```markdown
**Security scan:**
!`bash ${CLAUDE_PLUGIN_ROOT}/scripts/security-scan.sh $1`

**Performance analysis:**
!`bash ${CLAUDE_PLUGIN_ROOT}/scripts/perf-analyze.sh $1`

**Best practices check:**
!`bash ${CLAUDE_PLUGIN_ROOT}/scripts/best-practices.sh $1`
```

The labels keep the outputs organized. After them, the prompt asks Claude to analyze all results and produce one report covering critical issues needing immediate attention, performance optimization opportunities, security vulnerabilities and fixes, and an overall health score with recommendations.